An order-lookup tool whose schema requires an order ID should not assume the ID has been verified by the time its Go handler runs. In the Claude API Go SDK, the beta streaming tool runner passes over schema validation of tool input entirely. Whenever the developer has set `EagerInputStreaming` on one of the runner's tools, the handler for that tool should inspect the input itself. The runner in question is the one created by `client.Beta.Messages.NewToolRunnerStreaming`.